ISO 27001:2022 is the credential for Information Security Management that Anthropic maintains. It is listed for Anthropic's commercial products, among them Claude for Work and the Anthropic API. Anthropic holds a second ISO credential as well, ISO/IEC 42001:2023, but that one addresses a different subject, AI Management Systems. The version that Anthropic names for the information security standard is the one marked 2022.